**Q: Is 30 pages really the floor for an initiating-coverage report?**

It is. The initiating-coverage skill in Anthropic's anthropics/financial-services repository specifies the final report of Task 5 (Report Assembly) at 30-50 pages, with 30 as the minimum. The word count works the same way: 10,000-15,000 words, and no fewer than 10,000. The report must also carry 25-35 charts as embedded images and 12-20 comprehensive tables. For format, the skill asks for a professional DOCX, meaning a Word document, with clickable hyperlinks. These figures describe the equity research initiation report that ends the skill's five-task workflow.